Idle compaction, which summarizes conversations of 200K tokens or more that have been idle for about an hour, also runs in the VS Code extension and in the Code tab of Claude Desktop, according to the Claude changelog. In Claude Desktop's Code tab, it covers two kinds of session: those running on the user's own machine and those running over SSH.